**`PermissionUpdateDestination` (TypeScript Agent SDK)**

`PermissionUpdateDestination` is the type of the `destination` field that appears on every `PermissionUpdate` operation in the TypeScript Agent SDK. It accepts five strings. Three refer to settings: global user settings, per-directory project settings and local project settings. The other two refer to the current session only and to a CLI argument.

```typescript
type PermissionUpdateDestination =
 | "userSettings" // Global user settings
 | "projectSettings" // Per-directory project settings
 | "localSettings" // Local project settings
 | "session" // Current session only
 | "cliArg"; // CLI argument
```